Inspecting what a tool returned, under Inference hooks (Claude Enterprise only), means looking at a later prompt frame, the transcript request sent when the output goes back to Claude. The output is usually a `tool_result` block. In Cowork and Claude Code it can instead be a `user` message's `text` block, if it arrived while Claude was busy with other work. A placeholder may stand in for some results, and others never appear. The request that announces the calls has only their arguments; that request is the tool call frame.